Marek, a freelance developer, wrote a Claude Code plugin whose command points at a script under his own home folder. He is about to share the plugin with a client and realises that path exists only on his laptop.

The fix is `${CLAUDE_PLUGIN_ROOT}`, an environment variable that Claude Code plugin commands use to build portable paths to files bundled with the plugin. The examples in the plugin-dev plugin's command-development skill, in Anthropic's claude-plugins-official repository, start such paths with it and add the folder inside the plugin: `${CLAUDE_PLUGIN_ROOT}/scripts/...` for scripts, `${CLAUDE_PLUGIN_ROOT}/templates/...` for templates and `${CLAUDE_PLUGIN_ROOT}/config/...` for configuration.

It appears both in inline shell execution and in `@` file references:

```markdown
!`node ${CLAUDE_PLUGIN_ROOT}/scripts/quality-check.js $1`

Template structure: @${CLAUDE_PLUGIN_ROOT}/templates/api-documentation.md
```

Marek replaces his hard-coded prefix with the variable and keeps the rest of the path relative to the plugin.